**Separating secrets between the MCP tunnel proxy and client**

The proxy in a Claude Enterprise MCP tunnel must have no way to read the connect token or the key of the certificate authority (CA). The reference Docker Compose file enforces this by handing `mcp-proxy` just three read-only bind mounts, shown below. The tunnel client gets neither TLS file. It alone receives `./data/connect-token` as a file mount, again with `read_only: true` and `create_host_path: false`.

```yaml
    volumes:
      - {type: bind, source: ./config/mcp-proxy.yaml, target: /etc/mcp-gateway/config.yaml, read_only: true, bind: {create_host_path: false}}
      - {type: bind, source: ./data/tls.crt, target: /data/tls.crt, read_only: true, bind: {create_host_path: false}}
      - {type: bind, source: ./data/tls.key, target: /data/tls.key, read_only: true, bind: {create_host_path: false}}
```